A forum-moderation tool built on the Claude API labels each post as spam or not spam. Its scoring script treats anything other than the word "spam" as "not spam", so an empty response counts as a verdict. On clean posts, saying nothing earns full marks.

The script conflates "no answer" with a "negative" answer, which is a high-severity flaw in an eval (the cases and grading used to compare models, prompts or configurations). It is likely to make the numbers actively misleading, because a configuration that often produces nothing can look accurate at clearing harmless posts.

An audit report should lead with this finding, before anything that merely adds noise. The reviewer names the parsing function, explains that missing answers are being credited as negatives, suggests keeping the two outcomes separate, and leaves the decision to the eval's owner.